**Q: A cloud thread in my Claude Code project had edited a bunch of files, and when it picked up again the edits were gone. What happened?**

The likely cause is a sandbox that couldn't resume. In Claude Code Projects (public beta), a cloud thread works in its own cloud sandbox, which pauses between turns and resumes once the thread continues. When resuming isn't possible, the thread carries on from a fresh clone of the repository, and changes that were never committed can be lost.

To protect long tasks, ask Claude to commit and push work in progress, for example: "Commit and push as you go." Putting that rule in the project instructions reaches every new thread.